**Is it `files.retrieve`, `files.get`, or something else?**

*I keep guessing method names for looking up info about a single stored file in the Claude Files API (used with Managed Agents). What's the real one?*

The method is `retrieveMetadata`, under the beta namespace, and it takes the file's ID. In TypeScript syntax:

```ts
const metadata = await client.beta.files.retrieveMetadata(id);
```

It maps to `GET /v1/files/{id}`, the Get Metadata operation. That request concerns the file's metadata, not its contents. The contents have their own route, `GET /v1/files/{id}/content`, exposed in the SDK as `client.beta.files.download(id)`. Note that `/v1/files/{id}` is also the path for deletion, where the HTTP method is `DELETE` rather than `GET`.